A credential from the environment can end up counted as explicitly passed in the Anthropic Go SDK v2. Alongside an option such as `option.WithAPIKey(apiKey)`, it becomes a second credential, and a client given two fails on each Claude API request. This happens when code feeds the SDK's default options into `anthropic.NewClient`, which applies those defaults on its own. The call to leave out of the constructor's arguments is `anthropic.DefaultClientOptions()`.